**Q: I'm new to webhooks on the Claude API. Which basic moments in a session's life have their own event type?**

The Claude API's beta webhooks give each of these eight session moments its own event data type, meaning an object type that describes the data for that event:

- Created: `BetaWebhookSessionCreatedEventData`
- Pending: `BetaWebhookSessionPendingEventData`
- Running: `BetaWebhookSessionRunningEventData`
- Idled: `BetaWebhookSessionIdledEventData`
- Requiring action: `BetaWebhookSessionRequiresActionEventData`
- Updated: `BetaWebhookSessionUpdatedEventData`
- Archived: `BetaWebhookSessionArchivedEventData`
- Deleted: `BetaWebhookSessionDeletedEventData`

These eight are not the complete set of session-related types. The beta also has separate types for session status, session threads, a reached budget and an ended outcome evaluation.